A café owner, Luis, uploaded his customer survey CSV in the Claude app and asked for a correlation matrix, a grid of how each pair of variables relates, with surprises flagged. Claude called out one striking cell, and Luis is tempted to change his opening hours on the strength of it.

What Claude flags is a starting point only. A striking cell can be a real relationship. It can be a confound, where some other factor lies behind both variables. It can also be a quirk of this particular sample. The chart makes all three look the same.

Follow-up prompts are how Luis works out which one he has. He can click the cell to open its scatter plot and ask Claude to split it by a third variable. He checks the result against his own understanding, and the decision about what holds up is his.